For a neighborhood housing-report generator, a developer keeps a hand-edited table of which Claude models can look things up online and which can run calculations. The table goes stale with every model launch.

The Models API can supply this information instead. On October 6, 2026, it gained `capabilities.server_tools`, and both of its endpoints began reporting whether each model accepts the web search tool and the code execution tool:

```
GET /v1/models
GET /v1/models/{model_id}
```

Two fields have similar names and answer different questions. `capabilities.server_tools.code_execution` says whether the model accepts the code execution tool, so it is the one the report generator should read before offering calculations. The top-level `capabilities.code_execution` says whether code can call the other tools in the request. Reading the top-level field as a test for the code execution tool would check the wrong thing.